**When `workflow_run.phase_ended` arrives I just close the most recently started phase. Phases run in order, so that's safe, right?**

It matches today's behavior, but the Claude Managed Agents API (beta) doesn't guarantee it. For a dynamic workflow run, `workflow_run.phase_ended` carries three fields: `workflow_run_id`, `workflow_run_phase_id` and `phase_started_id`. The last one, `phase_started_id`, is the field for matching a phase's end to its start, so pair on it instead of on position.

Currently a run's phases go one at a time, in the order of the `phases` list from `workflow_run.created`, each at most once. Since none of that is promised, let your tracker hold more than one open phase, and close each by its `phase_started_id`.